**Comparison: six AI questions in the `is-this-a-problem` trap table**

The `is-this-a-problem` skill in the product-legal plugin of Anthropic's anthropics/claude-for-legal repository treats several AI-related questions as traps, meaning they sound simple but may not be. They differ in the underlying concern and in where Claude is told to send them. "AIA" below is the item that AI governance triage confirms is done before a feature ships, and IP means intellectual property.

| Question | Concern | What to ask | Handling |
|---|---|---|---|
| "Can we train on this data?" | Usage rights for the original collection purpose may not extend to training | What users were told at collection; their jurisdictions | Research the notice or consent given |
| "We're just fine-tuning on our data" | Training data rights, output IP and vendor obligations all change | What is in the training data | `/ai-governance-legal:vendor-ai-review` |
| "Can we use [AI vendor / LLM] for this?" | Vendor AI terms may permit training on inputs; an AIA may be needed | Whether there is an AI addendum; what data goes into the model | `/ai-governance-legal:use-case-triage` |
| "Can we add AI to this feature?" | The use case may not be in the registry and may trigger an AIA | Whether the AI is assistive or automated | `/ai-governance-legal:use-case-triage` |
| "The model just decides automatically" | Some jurisdictions regulate automated decisions made without human review | Who is affected, where, and whether a human is in the loop | Research the rules for those jurisdictions |
| "It's AI-generated content" | Output IP and disclosure duties vary by jurisdiction and vendor terms | Content type, audience, whether the vendor's ToS addresses output ownership | Route for research |

Three of the six go to a named AI governance command, while the other three are flagged for research.